**We're moving our Claude Desktop config from the regular Bedrock provider to Mantle. The key names look identical, so will my profile, SSO and service tier settings keep working?**

Most of them won't have any effect. In Claude Desktop on 3P (third-party inference), the Amazon Bedrock Mantle provider reuses the `inferenceBedrock*` key names, but just three of them apply:

- `inferenceBedrockRegion`
- `inferenceBedrockBearerToken`
- `inferenceBedrockBaseUrl`

Mantle ignores `inferenceBedrockProfile`, the `inferenceBedrockSso*` keys, `inferenceBedrockAwsDir`, `inferenceBedrockAwsCliPath` and `inferenceBedrockServiceTier`. Your profile, SSO and tier values are therefore disregarded after the switch, and you'll need to supply a bearer token, since Mantle supports only that form of authentication.